To validate a grant or RFP (request for proposals) submission, a bidder needs one checklist drawn from the solicitation. It should record the question deadline, the submission deadline with its time zone, and the submission method. It should list evaluation criteria with point values and each required form, certification, and attachment. It also covers the required sections in their named order, per-section and overall page limits, and format rules for font, size, margins, line spacing, file type, and file size. In Anthropic's Small Business plugin, the grant-rfp-writer skill's drafting reference calls this checklist the compliance matrix.